**Our gateway validates requests as an OAuth resource server. Should Claude Desktop on 3P send it the ID token or the access token?**

Send the access token. The `bearerTokenType` attribute of `inferenceIdpOidc` (the OpenID Connect identity provider object, available since version 2.7032.0) chooses which token goes out as the bearer. Its default, `id_token`, has your `clientId` as its audience (`aud`). The other value, `access_token`, suits a gateway, proxy, or server that validates as an OAuth resource server, and the token's audience must be that gateway, proxy, or server.

With Entra ID, the scopes decide the audience. Add the server's API scope to the `scopes` attribute, for example:

```
api://<server-app-id>/.default
```